**Telling a bad API key from an unauthorized one in Managed Agents**

Two different key problems can stop a request to a Claude Managed Agents endpoint (beta), and each has its own response. If no key was sent, or the one sent is invalid, the status is 401 and the error body's `error.type` reads `authentication_error`. If the key is not allowed to perform that particular operation, the status is 403 and the type reads `permission_error`.